`tool_use_id` is the identifier that a tool result needs in order to answer a particular tool call from Claude. When the Claude TypeScript SDK's streaming beta tool runner meets tool-input JSON that it cannot parse, the `tool_use` block never completed, and no such identifier exists to reply to. An `is_error` result, the tool result that flags a failure, is therefore unavailable, and the turn must be re-issued with a new runner. Here `runner` is the one that failed:

```typescript
runner = client.beta.messages.toolRunner({ ...runner.params });
```